A script that fetches today's tide tables from a website works on the laptop of a developer building a fishing-charter booking tool. Bundled into instructions that Claude runs through the Claude API, the same download never connects. The cause is the environment. Agent Skills, the directories of instructions and scripts that Claude uses when relevant, run on the Claude API in a sandboxed container belonging to the code execution tool. That container has no network access and no runtime package installation.

So the script can neither call the tide site nor install a missing library as it runs. One option is to ship the season's tide tables as a file inside the Skill directory, beside `SKILL.md`. Bundled files consume no context until accessed, and when Claude runs a script through bash, only its output enters the context window.